Your login page's Claude sign-in button and Claude's **Continue with Claude** dialog box (beta) should both lead a person to one account in your product. After signing up through the dialog box on the connector's claude.ai test page, you can confirm this. Log out of your product, click **Test again**, and pick the alternative that brings up your login page, then sign in with the button and finish the connection. That alternative is labeled **Use a different login**.